**Q: Anything short I can put at the start of a prompt so Claude is less likely to bluff?**

Try telling it upfront, "It's ok if you don't know." Anthropic suggests this as one way to reduce hallucinations, which are errors in which an AI model such as Claude makes something up.

The phrase addresses a known cause. AI models are trained to be helpful, so they want to supply some answer even when they aren't sure. A prompt might read: "It's ok if you don't know. What year was this town founded?" The tip lowers the chance of an invented answer but does not remove it, so exact details still deserve a check.